During a quarterly access review, Aisha notices that a reporting bot was given administrator standing in her company's Anthropic organization during setup and never dialed back. She wants to lower it.

The Claude API's Update Service Account endpoint handles this through the optional `organization_role` body parameter, which replaces the org-level role of a service account (a named non-human identity in the organization). It accepts `"admin"` or `"developer"`. Aisha sends this body to `POST /v1/organizations/service_accounts/{service_account_id}`:

```json
{"organization_role": "developer"}
```

Omitting the parameter, or sending `null`, leaves the role untouched. The call requires an OAuth access token with the `org:admin` scope, not an Admin API key. Should she later set the role to `admin`, she may need an interactive credential: a user OAuth token or a Console session.